Get chat messages is the Compliance API endpoint (Claude Enterprise only) that returns one chat's message content, attached files and inline artifacts, which are structured documents Claude generates inside a chat. It is the second step of an export. The chat ID in its path comes from paging through List chats (`GET /v1/compliance/apps/chats`), which returns metadata only. Call it once per chat with a Compliance Access Key:

```bash
curl --fail-with-body -sS \
  "https://api.anthropic.com/v1/compliance/apps/chats/claude_chat_01H5CWunD7RpVJ5bHa8RCkja/messages" \
  -H "x-api-key: $ANTHROPIC_COMPLIANCE_ACCESS_KEY" \
  -H "anthropic-version: 2026-10-21"
```